Describing a screenshot in words is a text-and-image-in, text-out task, and that matches the input and output types of Claude Opus 4.7 (`claude-opus-4-7`). Two numbers bound such work. One million tokens is the size of the model's context window, and 128K tokens is the most it can output on the synchronous Messages API. The second number is specific to synchronous calls; the Message Batches API has a higher beta limit of 300K output tokens with the `output-300k-2026-03-24` header.